`--max-concurrent-calls` was added to the beta worker commands `ant beta:worker poll` and `ant beta:worker run` in version 2.16.0 of the Anthropic CLI (`ant`), dated 2026-12-03. A value above 1 made the tool calls of different session threads run in parallel, and a negative value did the same with no limit. The default didn't change: calls still ran one at a time.

```sh
ant beta:worker poll --max-concurrent-calls 4
```